A teaching assistant preparing a single-cell workshop has a labeled example dataset. He wants students to train the label-aware integration model directly, without first training the unlabeled one.

scANVI, the semi-supervised model that uses cell type labels, can be trained from scratch. The reference `scrna_integration.md` in the scvi-tools skill of Anthropic's bio-research plugin presents this as Option A:

```python
scvi.model.SCANVI.setup_anndata(
    adata,
    layer="counts",
    batch_key="batch",
    labels_key="cell_type"
)

scanvi_model = scvi.model.SCANVI(
    adata,
    n_latent=30,
    n_layers=2
)

scanvi_model.train(max_epochs=200)
```

Setup names the counts layer, the batch column and the `cell_type` label column. The model has 30 latent dimensions and 2 layers, and training runs with `max_epochs=200`. He should tell students that this is the alternative route. The reference marks Option B as recommended, which initializes scANVI from a trained scVI model and then fine-tunes it with fewer epochs.